Quick validation of core media and event paths is the benefit claimed for keeping a React Native Zoom Video SDK test UI down to a single custom session screen. Such a minimal interface is also said to avoid any dependence on sample navigation complexity. Both claims are made by the Event Handling Pattern example in the Zoom plugin, a partner-built Claude plugin in Anthropic's knowledge-work-plugins GitHub repository.